**Q: I assumed every MCP server that supports events must at least implement polling as a baseline. Is that right?**

That assumption is mistaken. SEP-3415, the Model Context Protocol (MCP) Events extension proposal created 2026-10-05, makes no delivery mode mandatory, poll included. Universal compatibility would be nice, but requiring any single mode would put an unacceptable burden on implementers. Poll needs a history or a buffer, push needs a held connection, and webhook needs outbound HTTP and SSRF (server-side request forgery) hardening. The extension itself is opt-in as well. Each event type advertises the modes it supports through `events/list`, so a client should read that list and not presume that poll exists. The proposal says this may be revisited if deployments converge on a common subset in practice.